**Comparison: three uses of a collection in the Postman plugin**

Three components of the Postman plugin for Claude draw on a Postman collection, and each does something different with it. The descriptions below follow the plugin's listing in the Claude plugin marketplace on claude.com.

| Component | What it does with a collection | Also works from an OpenAPI spec |
|---|---|---|
| ai-readiness | Scores an existing collection | Yes, it scores a spec |
| api-documentation | Generates documentation from it | Yes, it generates docs from a spec |
| api-monitoring | Reuses its assertions | Not listed |

The components also differ in the occasions that call for them. With ai-readiness, the occasion is a question about AI agents: how well they can discover an API, call it, and recover from errors. It serves both for assessing that ability and for improving it.

For api-documentation, the occasions concern the contract and its presentation. Besides generating documentation, it is used when an API contract is being defined or improved, when API docs are being published, and when a documentation link needs to be shared.

The third, api-monitoring, is about checks that repeat over time. It is used to set up recurring API checks, to run a Postman Monitor or diagnose one, and to change a monitor's schedule. Private APIs are within its reach through a self-hosted runner.

A team holding one collection would therefore use ai-readiness to score it, api-documentation to turn it into published docs, and api-monitoring to apply its assertions on a schedule.